**`!help` in Claude Tag**

`!help` is the Claude Tag command that lists the commands Claude understands in your workspace. Send it with nothing after it:

```text
@Claude !help
```

Claude replies with the list. That list is not the same everywhere, because a command can be enabled for some workspaces and not for others. Two workspaces can therefore get different replies to the same `!help` message.